**Code Review and the Claude Code GitHub Action**

Code Review and the Claude Code GitHub Action are the two ways to put Claude to work on GitHub pull requests. Code Review is a managed service, available on Team and Enterprise plans, that an organization turns on; it comments on pull requests and is the recommended starting point for PR review. The GitHub Action, `anthropics/claude-code-action@v1`, is something you wire up yourself in a workflow. It takes over when Claude has to actually do something in CI, such as implement a change, rather than just comment.